**How long is Claude 101, and do I get anything for finishing?**

Plan on 2.5 hours. Claude 101, the Claude Academy course on using Claude for everyday work, is made up of 13 lessons and includes 1 quiz. It also offers a completion badge. Those 13 lessons run from a first conversation with Claude and effective prompting through projects, artifacts, skills, and connected tools, so the two and a half hours cover both the basics and a tour of the main features.